Personal Finance in Claude connects accounts through Plaid, a service that connects apps to banks. An account is linked only once the user signs in to their bank themselves through Plaid. At that step the user agrees to Plaid's terms and approves Claude's read-only access, so Claude doesn't ask for or see the bank password.